**Is it right that Qonto's operator agent once generated more than 500 invoices in a single batch?**

Yes, according to Anthropic's case study on Qonto, the business banking and bookkeeping platform. The customer in question manages 500-plus invoices a month for 550 clients. He gave his whole billing file to the operator agent, the Claude-powered agent in the Qonto app that handles high-frequency work such as invoicing and transfers, to see whether it could produce the batch in one shot. It did. At the time of the case study, he was weighing moving his entire client base to Qonto; the case study presents that as something he was considering, not a move he had made.